Account figures that appear in Claude's replies are visible to people viewing a shared snapshot of that chat, and so are the user's own messages. Numbers inside a chart or artifact Claude produced can show up as well. This is how sharing behaves when Claude drew on linked accounts through Personal Finance, so such figures are not hidden from the snapshot.